**Q: I remember Claude Enterprise offering Standard and Premium seats. Can we sign a new contract with a mix of those, or with Chat-only seats for lighter users?**

Not anymore. Every new Claude Enterprise plan uses the single Enterprise seat billing model. Standard and Premium seats are no longer offered for new contracts, and neither are Chat-only seats. Those options survive only as legacy plan types in organizations that already have them, and that arrangement is temporary: both legacy plan types move to the single Enterprise seat at their next renewal. A new customer therefore starts on the Enterprise seat, and an existing customer on legacy seats should expect the switch when the current contract renews.